**Q: For a non-promptable Claude product, should I filter user input, model output, or neither once the limits are built?**

Filter both directions. Place a lightweight model in the flow to examine what end customers submit and what Claude sends back, and decline whatever falls outside the product's task.

Suppose the product answers questions about orders. A request to write a poem should be declined at the input check, and a reply that strays from orders should be caught at the output check. This screening is one of the guardrails that keep your limits working over time. Anthropic's guide "Mitigate jailbreaks and prompt injections" shows how to do the check on what end customers send.